**Estimating spend when several models take part**

A single rate will not predict the cost of a Claude Managed Agents (beta) multiagent session whose threads run on different models. Price each thread by its own served model, then add any advisor consultations using the rates of the advisor's model. The advisor has no separate allowance, and neither do the threads; their costs are charged against one shared cap, the session budget.